Because the browser runs in your environment, your application is the source of truth for open tabs in the browser use tool (`browser_toolset_20260801`) on the Claude API. It describes each tab with an entry like this one:

```json
{ "tab_id": "tab-1", "title": "Documentation", "url": "https://example.com/docs", "active": true }
```

Claude addresses tabs through the `tab_id` value, which it learns from text the API renders and not from the raw structure. The entries go in the `tabs` array of a content block whose `type` is `browser_state`. That block may also include a `state_changes` array.